**A browser research analyst with a live tool feed**

For a browser chat in which users watch a research analyst's answer stream in while its tool calls appear in a live feed, Anthropic offers a complete example. Every conversation in the app corresponds to a single persistent session of Claude Managed Agents, the beta feature of Claude Platform that runs the agent loop server-side. The chat surface comes from Vercel's Chat SDK, which gives the example its name: the Chat SDK quickstart, found at `managed-agents/chat-sdk` in `anthropics/claude-quickstarts` on GitHub.